Reporting content to Anthropic does not have to start with the "thumbs down" button on a Claude response. A user who wants another route can open "Report a Concern: Australian DIS Standard compliance" in the Claude Help Center, where DIS Standard means Digital Industry Standard. A link there leads to the additional reporting options that Anthropic provides.